An engineering manager wants to learn how his on-call staff phrased a request to Claude in Slack last week, so that he can reuse the wording. An admin colleague tells him that nobody can see those messages, because the settings contain no message log.

The colleague is only half right. Claude Tag, which puts Claude to work in Slack channels, offers no admin page listing individual messages, yet conversation content is readable by two routes. First, anyone in a Slack channel can read the threads where Claude works, so the manager can open the thread if he belongs to that channel. Second, Anthropic keeps a transcript of each session (Claude's working conversation), and an organization can read those transcripts through the Compliance API. That second route has two conditions: the organization is on the Enterprise plan, and the Compliance API is enabled.